**Supplement or replace: a decision guide for prep-course students using `/law-student:study-plan`**

The study-plan skill belongs to the Law Student plugin in Anthropic's claude-for-legal GitHub repository. Before it builds a schedule, it settles how its plan relates to any commercial prep course the student is taking. This is Step 2.5 of its workflow.

**Does the question apply?** The skill checks the `Prep course` field in `~/.claude/plugins/config/claude-for-legal/law-student/CLAUDE.md`, the student's profile. If the field names a structured commercial prep course, the step runs. If it reads `self` or `N/A`, the step is skipped, since there is nothing to supplement.

**Choose supplement if you are following the course calendar.** The prep course remains the primary curriculum and its calendar is not rebuilt. The daily schedule is lighter. It adds extra MBE drilling on weak subjects, targeted essay practice and flashcard loops on topics you are missing, and it does not duplicate what the course covers. The skill also records a caveat in `confidence_flags`, the plan's list of assumptions: the plan assumes you are on track with the course for primary coverage, and you should say so if you fall behind so that it can be re-planned.

**Choose replace if you are not following it**, perhaps because its pacing doesn't work for your life. You drop the prep-course calendar, and the skill builds everything: subjects, hours, phases and schedule.

**You cannot choose both.** The skill instructs Claude to ask this as a single question and wait for the reply. Its stated reason is burnout: running two full curricula against each other is "how students blow up in week 4." The answer is stored in the YAML plan as `prep_course_mode: supplement | replace`.